**Critical Principle 1 of report assembly**

Critical Principle 1 in the Task 5 (Report Assembly) reference of Anthropic's initiating-coverage skill holds that a good equity research report is "text-dense with lots of illustrating images". The file, in the anthropics/financial-services repository, sets a target density of 60-80% page coverage. Every page should carry both text and visuals. Charts should be interspersed through the text and not grouped, averaging at least one per page, which the file puts at 25-35+ charts. Tables should break up large blocks of text.